**I'm on a headless VM with `data/ca.crt` for my MCP tunnel. Do I have to copy the file to my laptop to give it to Anthropic?**

Pasting works too. For a manual install of MCP tunnels on Claude Platform (research preview), open the tunnel detail page in the Claude Console, scroll to the **Certificates** section, and click **Add certificate**. You then have two options. **Choose file** uploads the CA certificate directly and accepts `.pem`, `.crt` and `.cer` files. Alternatively, print it on the VM and paste the contents:

```bash
cat data/ca.crt
```

You can confirm that it worked by looking next to the tunnel's name: the **Needs certificate** badge disappears once a certificate is registered. Anthropic verifies the tunnel's inner TLS handshake against this CA.